An engineer designing her own multi-stage assistant worries that loading every instruction document at startup will crowd out room for the actual work. She looks for an example of another approach.

The clinical-trial-protocol skill in Anthropic's anthropics/healthcare GitHub repository uses on-demand loading. Its workflow is split into subskills, which are markdown files that each hold the instructions for one step. The skill tells Claude to read a subskill file when its step is ready to execute, not before, and then to execute all instructions within it. The wording is direct: "Do NOT read subskill files in advance. Only read them at the moment of execution."

For example, `references/03-protocol-intervention.md` is read only when Step 3 executes. The skill gives its reasons: pre-reading all subskills wastes context and memory, and subskills should load only when they are actually needed.